A growth marketer keeps typing the same note under signup charts: accounts that were reactivated should not count as signups. She has started saving the sentence in a text file so that she can paste it each week.

Claude Tag has channel memory, where Claude saves a correction for a whole channel. A reply in a thread gets the chart in that thread redrawn. When a correction to how a metric is counted should apply from now on, the step to take is asking Claude to remember it for the channel. Under a chart drawn from the team's data warehouse, she replies: "@Claude reactivated accounts should not count as signups. Remember this for the channel."